`eval/replay-results.md` is the file where a team using Anthropic's On-Call Kit writes the outcome of a replay evaluation, the kit's procedure for grading its playbooks against past incidents. It holds a table with four items per row: the incident, the grade, one line explaining why, and a link. For every ❌ (wrong) or 🚫 (harmful) grade, the file also contains the playbook amendment that would have prevented it, written as a concrete proposed diff.